**Q: We're about to launch a site with Zoom meetings built in, and our audience uses all sorts of devices. What should we do so it works for as many people as possible?**

A: The browser-support reference in the Zoom plugin for Claude (anthropics/knowledge-work-plugins) makes four recommendations for maximum compatibility with the Zoom Meeting SDK for Web. Use Chrome or Edge on desktop. Enable the SharedArrayBuffer headers, meaning COOP/COEP, so that HD features work. Test on iOS Safari to cover mobile users. Finally, provide fallback messaging for unsupported features. Such messaging would apply, for example, to virtual backgrounds, which the reference lists as unavailable on Safari, iOS and Android.